Deploying the new key is the third step in replacing a legacy workspace API key on Claude Platform with a personal or service account key. It means swapping the old key wherever the integration reads it, usually the `ANTHROPIC_API_KEY` environment variable or a secrets manager entry. A key scoped to the organization adds a requirement: Claude API requests must also send the `anthropic-workspace-id` header. The Python SDK can set it once per client:

```python
workspace_client = Anthropic(
    default_headers={"anthropic-workspace-id": "wrkspc_01AbCdEfGhJkLmNpQrStUvWx"},
)
```